**Q: I thought skills in Claude Code always load lazily. Does a subagent's `skills` field work that way too, and is it an allowlist?**

No on both counts. A subagent is an agent that runs its own loop in isolated context. The full content of every skill listed in its `skills` field loads into the subagent's context at launch, not on demand. Listing a long skill there means the subagent carries all of it from the start.

The field doesn't restrict the subagent either. It can still discover and invoke unlisted project, user, and plugin skills through the Skill tool. List the skills that the subagent should have immediately, and let it find the others when needed.